A tutoring app keeps long conversations cached. When Claude refuses a request, the app resends it to a different model, and the developer notices that the whole history is paid for as fresh caching a second time.

Fallback credit, a beta feature of Claude Platform, addresses this. A refusal can carry a credit token. If the retry on another model includes that token, the retry is billed at cache read prices, so the conversation isn't paid to be cached twice. The cache read price depends on the model.

In the Python SDK, take the token from the refused response and pass it along:

```python
token = response.stop_details.fallback_credit_token
retry = client.beta.messages.create(
    model="claude-opus-4-8",
    max_tokens=1024,
    cache_control={"type": "ephemeral"},
    messages=messages,
    fallback_credit_token=token or anthropic.omit,
    betas=["fallback-credit-2026-07-01"],
)
```

Here `messages` is the original conversation, and the refused request went to `claude-opus-5-5` with the same beta header.